**How to start building a Claude Code plugin with plugin-dev**

The Plugin Developer Toolkit (plugin-dev) is a plugin in the claude.com marketplace for people who build Claude Code plugins. Its skills help with creating agents, commands, hooks and MCP integrations, and it also gives guidance on plugin structure. There are two ways to put it to work.

**Option 1: run the guided workflow.** Enter this slash command:

```
/plugin-dev:create-plugin
```

The command begins an 8-phase guided workflow. It walks the user through discovery, planning, design, implementation, validation, testing, and documentation, so a plugin is taken from its early stages through to being tested and documented.

**Option 2: ask a question.** A developer who needs help with one topic can phrase it as a plain question, and plugin-dev loads the relevant skill automatically. The marketplace listing offers three sample questions:

- "how do I create a PreToolUse hook?"
- "how do I set up an MCP server?"
- "what's the best plugin structure?"

PreToolUse, named in the first question, is one of the hook event types that the toolkit's hook development skill covers. The second question concerns MCP server integration, and the third concerns plugin structure, both of which are subjects of the toolkit's skills. With this route the skill does not have to be selected by hand, because the question itself causes it to load.